**Why a RAG system can answer completely wrong**

When a Retrieval Augmented Generation (RAG) system inserts irrelevant context into a prompt, the answer that comes back can be entirely incorrect. One cause is the way the source documents were cut into pieces. Each piece should hold together in meaning and be useful as context once retrieved. The process of producing those pieces is called text chunking, and Claude Academy's "Claude with Amazon Bedrock" course treats it as one of the most critical parts of building a RAG pipeline.